**`generate_html_with_claude` with the full aesthetics prompt**

`generate_html_with_claude(system_prompt, user_prompt)` is the Python helper in the Claude Cookbook guide "Prompting for frontend aesthetics" (October 21, 2025). It streams a reply from `claude-sonnet-5-5` through the Anthropic Python SDK, extracts the HTML, saves it and opens it. A design prompt is applied by joining it to the base system prompt with a blank line. Here `BASE_SYSTEM_PROMPT` asks for self-contained HTML and `DISTILLED_AESTHETICS_PROMPT` is the guide's full design guidance:

```python
USER_PROMPT = "Create a SaaS landing page for a project management tool"

generate_html_with_claude(BASE_SYSTEM_PROMPT + "\n\n" + DISTILLED_AESTHETICS_PROMPT, USER_PROMPT)
```

The guide's example run finished in 98.2 seconds, wrote `html_outputs/20251021_101010.html` and opened that file in the browser.